**How does a Claude for Legal plugin know my team's way of doing things, and can I change what it has on file later?**

Each Claude for Legal plugin learns your playbook through a setup interview and writes what it learns to a practice profile file:

```
~/.claude/plugins/config/claude-for-legal/<plugin>/CLAUDE.md
```

Every skill reads from that profile. The `<plugin>` part of the path is the plugin's name. The profile belongs to you, and there are three ways to change it: edit the file yourself, re-run setup, or tell a skill to update it.